Thousands of times a day, a marine-forecast text service sends Claude Sonnet 5.5 the same short instructions, roughly 300 tokens on how to phrase wind and swell for fishermen. Its developer hopes to stop paying full price for that repeated text.

Prompt caching is the feature for reused prompt content: on Claude Sonnet 5.5, a cache read costs $0.10 per million tokens against $2 for ordinary input. It has a size floor, however. The minimum cacheable prompt length on Claude Sonnet 5.5 is 512 tokens, and a 300-token prompt falls short of it.

Before building around caching, the developer should count the tokens in the part that repeats. If the service later adds a harbor glossary and sample forecasts, pushing the reused text to 512 tokens or more, it becomes long enough for this model to cache.